Amara administers Claude Code runners for a team with a very large repository, and each cloud session waits for the code to download before work begins. Runners are the processes that execute sessions inside her network in a self-hosted environment, a public beta on Team and Enterprise plans.

She has three options, depending on her setup:

- **Skip the fresh clone** by supplying a pre-warmed checkout, a deliberate setup in which the filesystem is reused between runner restarts. It must never be reused across owners.
- **Confirm that the runner uses it** if a pre-warmed checkout is already supplied and starts are still slow.
- **Fetch less history** if the runner clones and then exits after one session. She lowers `CLAUDE_RUNNER_FETCH_DEPTH` from its default of 50 commits.

When a `checkout` lifecycle hook is configured, it runs in place of the runner's clone. In that case Amara examines what the hook does instead.